The `oldest_queued_at` value in self-hosted Claude Managed Agents (beta) queue stats is the timestamp of the oldest item still in the queue, and it shows how long that item has waited. An item qualifies if it is waiting to be claimed or if it was claimed but not yet acknowledged. With no such item the value is `null`, which SDKs represent differently:

| SDK | Empty value |
| --- | --- |
| Python, Rust | `None` |
| Ruby | `nil` |
| Java | `Optional.empty()` |
| Go | `""` |